**What a `null` `reply_mode` does and doesn't prove**

`"reply_mode": null` on a Claude Tag channel means that the channel stores no mode, and a read of what applies gives its source as `{"type": "default"}`. It isn't proof that Claude uses `automatic`. A person may have chosen a mode in Slack that wasn't stored, for instance before the channel was set up. That mode still applies, and a later read from the Claude Tag API (beta, Claude Enterprise only) can return it where `null` was.